An embedded-systems developer, Jonas, spends his day moving between a code repository, Docker containers, a local database and a test device on his desk. He pastes output from each into Claude and then carries the suggestions back by hand.

Desktop extensions can cover that whole range for Claude Desktop. They are installable packages that run Model Context Protocol (MCP) servers, the link between Claude and outside tools, locally on his machine. The local resources they can reach include:

- the filesystem directly, for code editing and Git operations
- locally installed tools like Docker, IDEs and databases
- desktop applications, controlled via local APIs
- hardware, integrated for specialized workflows

Remote connectors cannot reach these local resources. Jonas would therefore install desktop extensions in Claude Desktop for the tools he wants Claude to work with.